**Q: Is the automatic import of earlier third-party sessions on by default, or do I enable it?**

That depends on how you manage Claude Desktop on 3P, the desktop app set up with a third-party inference provider. In Enterprise Admin Console organizations it's on by default, and you'll find it under Capabilities > Claude.ai data import > Automatically import earlier third-party sessions.

Elsewhere, it runs only when two conditions are met: an organization ID is configured, and an admin sets `automatic3pImport`. The feature brings over local data such as sessions, projects, and memory on computers that already ran Claude Desktop on 3P under an earlier configuration.